A marketing analyst at a travel company has been burned by AI answers that give a number with no hint of where it came from. She wants to trace every figure before she shares it. The Supermetrics connector for Claude works in a way that lets her. She asks a question, and Claude calls whichever Supermetrics tools are relevant. The Supermetrics server sends back normalized data drawn from hundreds of marketing sources, and it attaches a source, a timestamp and the transformation logic. Claude then reasons over those results and recommends a next step. Because source and timestamp come with every figure, she can see which platform a number came from and when.